**The Problem and Constraints sections of an incident intent.md**

The Problem section of the example incident intent.md in the AI-native SDLC playbook holds the Claude monitoring agent's evidence: the breached reading, the recent release and the exact code change.

```markdown
## Problem
The 5xx rate on GET /claims/{id}/status read 1.9% at 14:00. The 30-day mean is 0.2%.
Release 4f2c9e1 went out at 13:52. It changes CACHE_SECONDS in StatusPanel.tsx from 60 to 0.
With no cache, every page view reaches claims-core, which allows 50 requests a second (CLAUDE.md).
```

Claims-core is the older system behind the endpoint. The Constraints section cites the panel's spec.md, which allows status to be up to 60 seconds old.